**Which identity needs Mantle's IAM actions**

Permission to call Amazon Bedrock's Mantle endpoint from a Claude apps gateway belongs on one of two identities. When the upstream has an `assume_role` block (supported on Mantle from Claude Code v2.1.318), Mantle's IAM actions go to the assumed role. When it has none, they go to the AWS identity of the upstream itself. Credentials are configured with the keys already used for Bedrock upstreams, placed in the `mantle` upstream's optional `auth` block.